Satispay saw Claude spread beyond its engineering organization, with Claude Cowork adopted organically across several business units, according to Anthropic's case study. After Claude skills became visible internally, requests arrived at a rate of roughly 20 a day from finance, legal, marketing and operations. One came from the CFO, who asked for access to financial analysis skills he had spotted himself.